**Having Claude reply in Slack only when mentioned**

Claude Tag picks up untagged Slack posts when it judges that a reply is warranted, and some channels would prefer that Claude speak only when called on. To get that, phrase the request as a lasting rule for the channel, because Claude carries a statement of standing channel behavior past the current conversation. The message to send is `@Claude stay quiet in this channel unless tagged.`, which names the channel as its scope and tagging as the exception.